**Between one region and anywhere: the middle routing option**

Higher availability than a single region, with requests still confined to a broad geography, is the middle choice on Claude Models on Google Cloud (Google managed). Two geographies are available. For the European Union, the region value is `"eu"` and the host is `aiplatform.eu.rep.googleapis.com`. For the United States, they are `"us"` and `aiplatform.us.rep.googleapis.com`. Any region inside the chosen geography can receive the request. These are called multi-region endpoints.